**Backpressure and queueing in the Zoom plugin's distributed meeting design**

Backpressure and queueing is the fourth of five core considerations in the distributed meeting architecture from the partner-built Zoom plugin in anthropics/knowledge-work-plugins. It has two rules. All webhook events and all meeting commands go onto a queue. Poison messages, which are messages that cannot be processed successfully, are routed to a DLQ, a dead letter queue. The architecture's reference topology includes a Dead Letter Reprocessor among its Recovery Services.